The callback check, code exchange and ID token validation of Sign in with Claude (Steps 2 to 4 of the beta flow) need values from the start of the sign-in, even when a pushed authorization request kept them out of the browser. On each click, generate fresh ones and keep them, along with `request_uri`, in the user's session. Those values are `state`, `nonce` and the code verifier, produced in Python as follows, with `create_s256_code_challenge` coming from authlib:

```python
code_verifier = secrets.token_urlsafe(64)
code_challenge = create_s256_code_challenge(code_verifier)
state = secrets.token_urlsafe(32)
nonce = secrets.token_urlsafe(32)
```